**I'd rather stay in the terminal. How do I enable everything for Anthropic-managed Claude and then prove it worked?**

Claude Models on Google Cloud (Anthropic managed) needs two services on the project, and a single command enables both:

```bash
gcloud services enable claude.googleapis.com \
  anthropic-managed-claude.cloudpartnerservices.goog \
  --project=my-project-id
```

To verify, list the enabled services and look for both names in the output:

```bash
gcloud services list --enabled --project=my-project-id
```

In each command, swap `my-project-id` for your real project ID. You do this once for each project that makes calls. Teammates who prefer the browser can enable the same two services under **APIs & Services** or from the Claude page in the Google Cloud console.